# Checklist: configuration keys that add firewall hosts in Claude Desktop on 3P

Use this checklist whenever the configuration of Claude Desktop on third-party (3P) changes. Each key below turns on an optional feature, and the feature needs matching entries on the perimeter firewall, the corporate network control over what a device can reach.

- [ ] **`otlpEndpoint`** (OpenTelemetry export). Allow the host in this URL. Note the port and scheme, since the URL can name a port other than 443 and can be plain `http://`.

- [ ] **`managedMcpServers`** (managed MCP servers). Go through the entries one by one. Allow each server URL's host, then `oauth.authorizationServer` and `login.microsoftonline.com` if the entry is configured with them. Google's Gmail server needs `gmail.googleapis.com` in addition.

- [ ] **`allowedEgressHosts`** (sandbox web access). This key is the agent egress allowlist, which governs the agent's web-fetch and shell tools. It is independent of the firewall, so every host in it also needs a firewall entry to be reachable. To expand `$packageManagers` into individual hosts, open the **Egress** section of the in-app configuration window. Where public web pages are open to Web Fetch, add the websites that Claude should open.

- [ ] **`sshHostAllowlist`** (SSH remote sessions). Setting it enables the feature, which requires `downloads.claude.ai`.

For `otlpEndpoint`, `managedMcpServers`, and `allowedEgressHosts`, the hosts come mostly from values that you supply, so editing one of them can call for a new rule. After a change, export the allowlist from the **Egress** section as a text file for the firewall team; an entry with another port appears there as `host:port`. Rules match on hostname (SNI), and path-level rules aren't required.